Without access to the Docker daemon's socket, a worker in the Docker Compose stack of self-hosted Claude Managed Agents exits, and with no worker polling the environment, an agent's tool call never finishes. The repair is to give the stack the daemon's socket path in `.env` and then run `docker compose up -d` again in the Compose terminal. The worker's exit message names the variable that takes this path: `CMA_DOCKER_SOCKET`.